A data scientist at a travel-booking company has six ideas for trimming her agent's Claude API spend and limited time to test them. Should she try each idea alone, or every mix of them?

The Claude Cookbook notebook "Cost Optimization on the Claude API" (August 9, 2026) takes the first route. It starts from one fixed configuration, Sonnet at medium effort with prompt caching, and adds a single cost lever at a time, such as tool search deferral, context editing or the code execution tool. It does this for simplicity and states the limit: a true multivariate sweep would test every combination of levers, in case two particular levers compound one another. She can copy the one-at-a-time method for a first pass, but its results do not show how two levers behave together. That takes a run with both enabled.